**Q: My team keeps hearing about Claude Approvals. Where do we say who has to sign off on a pull request, and can we use it on our plan?**

In Claude Approvals, the requirements live in your repository. You write rules in a policy file, `.claude/approvals.yml`, and those rules decide who has to approve a given pull request. A rule can base its decision on which files changed, on details of the pull request such as its author or size, or on a classifier, which is a question about the change that gets answered for each pull request.

Availability depends on your plan. Claude Approvals is in public beta, and it's offered to organizations on Team and Enterprise plans.